**Replacing a hand-written checker in a recipe app**

A cooking app sends pasted blog posts to Claude and wants back a title and other recipe fields. The developer, working in Python, has written a function that loads the reply and checks each field by hand.

Structured outputs in the Claude API hold a response to a JSON schema, and the recommended way to use them from the SDK is `client.messages.parse()`. That method validates the response against the schema automatically, which is the job the home-made function was doing.

Some code in the app may still call `messages.create()` directly. There the schema belongs inside the `format` field of `output_config`, in this shape, where the inner braces stand for the format definition:

```
output_config: {format: {...}}
```

For new recipe-extraction code, `client.messages.parse()` is the first choice because validation comes with the call.